Your mail server's certificate was signed by the company's own certificate authority, and self-hosted Claude Managed Agents on Docker Compose has to trust it. Place the authority's certificate next to `docker-compose.yml` under the name `ca.pem`, then run `chmod go+r ca.pem`. In `docker-compose.yml`, uncomment the mount to `/etc/cma-server/ca.pem`; a `cma-server` service with its own `volumes:` list needs the mount there too. Add this to `.env` and restart:

```text
SSL_CERT_FILE=/etc/cma-server/ca.pem
```

Where `.env` already defines `SSL_CERT_FILE`, add the certificate to that existing file instead, then restart.